A developer building a tutoring app on Opus 5.5 keeps most turns light, then edits the request's effort setting whenever a student asks something hard. Each time, the cached conversation is lost. The cause is that changing the top-level `output_config.effort` on the Claude API invalidates cached messages.

The fix is a per-message effort change. Send the beta `mid-conversation-output-config-2026-07-01`, leave the top-level effort at `low` on every request, and append an empty system message with the new level just before the user message that needs more care. In Python:

```python
EFFORT_BETA = "mid-conversation-output-config-2026-07-01"

# Raise effort in a message, which keeps the cache
history.append({"role": "system", "content": [], "output_config": {"effort": "high"}})
history.append({"role": "user", "content": hard_question})
extra = {"betas": [EFFORT_BETA], "output_config": {"effort": "low"}}
```

`extra` holds the request's added parameters. The pattern works on 5.5 models with adaptive thinking, but not with Haiku 5.5's thinking off or Sonnet 5.5's `between_tools`.